**When a process is slow**

Complaints such as "too many steps", "bottleneck", and "this process is slow" point to a business process that needs analysis and improvement. Requests like "streamline this workflow" and "how can we improve" point the same way. All five phrases are listed as triggers for a skill in the Operations plugin on the Claude marketplace, and that skill is `process-optimization`.